**Where files come from, where they land, and whether the location is reported**

Three decisions shape file handling when Claude drives a browser: which folders uploads may come from, which folder receives downloads, and whether the state report may carry a download's `path`. A yes to the third still isn't enough for a file outside the download folder, whose `path` stays out of the report. In the Anthropic TypeScript SDK's browser toolset (beta), the answers become these options:

```typescript
import { BetaNodeFilePolicy } from "@anthropic-ai/sdk/helpers/beta/toolsets/node";

const filePolicy = new BetaNodeFilePolicy({
  uploadRoots: ["/task/uploads"],
  downloadDir: "/task/downloads",
  exposeDownloadPaths: false
});
```

Python's `BetaLocalFilePolicy` names the same three `upload_roots`, `download_dir` and `expose_download_paths`.